Ibrahim maintains a Claude Code add-on for a large monorepo and gets two bug reports. Sometimes a slow check seems never to have run, and a deeply nested dependency view shows nothing at all.

The add-on is a Claude Code mod, a plugin that registers hooks on events, and both hooks and mods API calls run under time and size limits. Claude Code skips a hook that exceeds a time limit. A hook's own execution time for one event is capped at 40 seconds on v2.1.339 or later and 10 seconds on earlier versions (50 milliseconds for `prompt.edit`), excluding time inside `next` or a mods API call other than `$.clock.sleep`.

The blank view is a size problem: a `ui.render` tree over the nesting, element, `Raster` cell, or `Image` byte limit isn't drawn. Ibrahim should shorten the check and return a flatter, smaller tree.